# Troubleshooting: `CRYPT_E_NO_REVOCATION_CHECK (0x80092012)`

**Applies to:** Claude Desktop on 3P on Windows, loading a plugin marketplace (a catalog of Claude plugins) from a git repository.

**Symptom.** The marketplace doesn't load, and the error is `CRYPT_E_NO_REVOCATION_CHECK (0x80092012)`. Claude Desktop reports load failures in a banner on the **Plugins** page.

**Cause.** Git was unable to check whether a certificate has been revoked. One way this happens is that a TLS-inspecting proxy issued the server's certificate with no certificate revocation list (CRL) address in it.

**Fix A: change the proxy.** Have it issue certificates that carry a CRL address that devices can reach.

**Fix B: change git on each device.** Open a terminal as an administrator and run:

```powershell
git config --system http.https://github.com/.sslBackend schannel
git config --system http.https://github.com/.schannelCheckRevoke best-effort
```

If the marketplace entry has `"source": "git"`, swap `https://github.com/` in both lines for an address built from the entry's `url`: `https://`, then the host name and any port, then a closing slash. An example is `https://git.example.com:8443/`.

With these two settings, git clones from that server instead of stopping at the error. A certificate that Windows finds revoked is still refused, and git's connections to other servers behave as before.

**Confirm.** Click **Retry** in the banner. The marketplace's plugins should appear on the **Plugins** page without restarting the app.

**If the error persists.** Compare the address in the two settings with the marketplace's host. Git gives no warning when they don't match.